**Should I leave web access on "just in case"? My Claude Managed Agents agent takes whatever tasks people hand it.**

Keep it off. The two web tools, `web_fetch` and `web_search`, should be enabled only when the job as described needs the web, and an open-ended or general-purpose job like yours doesn't meet that bar. They are separate tools in the built-in `agent_toolset_20260401` toolset, so each needs its own item in that entry's `configs` array:

```json
"configs": [
  { "name": "web_fetch", "enabled": false },
  { "name": "web_search", "enabled": false }
]
```

For a job that does call for the web, such as one described as looking things up online, set `enabled` to true on the tool it requires. These settings go in `tools` on `POST /v1/agents`, under the `managed-agents-2026-04-01` beta.